**Browser use as a client toolset**

Browser use, with the identifier `browser_toolset_20260801`, launched on the Claude API on August 19, 2026. It was a client toolset: the browser being driven was hosted by the developer's own application. Its working area was a browser viewport, not an entire desktop. Within that viewport it read the page itself, including the accessibility tree, the elements, the forms, and the tabs. At launch it was available for Claude Fable 5, Claude Mythos 5, Claude Opus 5, Claude Sonnet 5, and Claude Opus 4.8.